# How to get structured output from an SDK message thread

Message threads, in beta on the Claude Messages API under the header `message-threads-2026-08-12`, let a long conversation send only its new messages on each turn. The SDK thread helper manages those requests and can also return parsed, structured results.

**Step 1: Settle the output format first.** Supply the format at the time you create the helper. No later turn can replace it.

**Step 2: Use your language's route to the parsed value.**

- **Python and TypeScript:** call `thread.parse(...)`.
- **C#:** build the helper with `client.Beta.Messages.Thread<T>(...)`.
- **Go:** point `Params.OutputConfig.Format.Schema` at a struct. `Send` unmarshals the result into it.
- **Java:** create the helper through `thread(...)` together with `outputConfig(MyClass.class)`.
- **PHP:** name a model class in `outputConfig`. `send()` then sets `parsed` on the text blocks.
- **Ruby:** give `thread(...)` the argument `output_config: {format: MyModel}` and read `reply.parsed_output` afterward.

**Step 3: Adjust the changeable fields as the conversation runs.** The helper's update mechanism handles fields that are allowed to vary. Suppose a Go agent finds that its structured replies need more room. It assigns a new value directly:

```go
thread.Params.MaxTokens = 4096
```

The assignment triggers no request. The value takes effect on the next turn and on every turn after it. The other SDKs use a method for the same job: `thread.update(...)` in Python, TypeScript and Ruby, `thread.update(b -> ...)` in Java, `thread.Update(p => p with { ... })` in C# and `$thread->update([...])` in PHP.

An update is no way around Step 1. The output format that the helper received at creation governs the later turns of that thread.